**How Claude Code guarded its configuration against data loss**

To prevent data loss, Claude Code adopted a rotation scheme on January 27, 2026. Under it, the 5 most recent copies were retained, and each one carried a timestamp. This scheme arrived in version 2.1.20 and applied to Claude Code's config backups.